**Region operations in the Zoom Contact Center API**

`ListRegions` and `CreateARegion` work on the regions collection of the Zoom Contact Center API, listing and creating regions. `GetARegion`, `UpdateARegion` and `DeleteARegion` work on one region selected by `{regionId}`, reading, updating and deleting it. All five operation IDs begin with a capital letter.

```
GET    /contact_center/regions             ListRegions
POST   /contact_center/regions             CreateARegion
GET    /contact_center/regions/{regionId}  GetARegion
PATCH  /contact_center/regions/{regionId}  UpdateARegion
DELETE /contact_center/regions/{regionId}  DeleteARegion
```